On his second week, a platform engineer is handed a ticket: get the accounting team's month-end automation running, and find out what messages the scheduler should send it. He has the repository cloned and an API key, but no idea which command to run.

The agent in question is the Month-End Closer managed-agent template in the GitHub repository anthropics/financial-services. From the template's directory, `managed-agent-cookbooks/month-end-closer`, he exports two environment variables and runs the shared deploy script:

```bash
export ANTHROPIC_API_KEY=sk-ant-...
export GL_MCP_URL=...
../../scripts/deploy-managed-agent.sh month-end-closer
```

The path is relative, climbing two levels to reach `scripts`, so the working directory matters. The script uploads skills, creates the leaf workers, and calls `POST /v1/agents` with the resolved config. For the second half of his ticket, the example steering events that direct the agent's work are in the template's `steering-examples.json`.